Running a hiring pipeline involves seeing where applications stand and changing their status. In Greenhouse, Claude can view every application by job and stage, advance candidates, convert prospects and record hires. Rejections work in both directions: Claude can reject a candidate or unreject one, with the right reason. These pipeline actions are described under "Applications and pipeline" in the Claude marketplace listing for the official Greenhouse MCP server.